Wait until no session is live: that is the timing the runbook gives for one maintenance step in the `openshell/` demo, part of the self-hosted sandbox demos in anthropics/claude-quickstarts. Sessions there run in NVIDIA OpenShell sandboxes, and the step halts all sandboxes that are running at that moment. The step in question is a restart of the OpenShell gateway.